An identity engineer at a biotech startup is ready to unassign two hundred people from the Claude app in her identity provider (IdP) to empty out the old Claude Enterprise organization. Those same people now work in Claude Desktop on 3P, with inference on the startup's cloud provider and settings delivered by an Enterprise Admin Console organization. Both organizations are fed by one SCIM directory.

She should pause before the bulk change. With SCIM provisioning, users removed from the IdP app are removed from Claude Enterprise automatically. When an Enterprise Admin Console organization shares the SCIM directory with the Claude Enterprise organization, the admin should first check how removing users from the IdP app affects the console organization, and only then remove them.